Raising or lowering effort a few turns into a conversation is not an option on some Claude models used with thinking turned off through the Messages API. The affected models are the several that switch thinking off only when effort is `high` or lower, a group that includes Claude Sonnet 5.5, Claude Haiku 5.5 and Claude Opus 5. To see which models belong to the group, check "Thinking types by model" in Thinking configuration.